**I run the books for a small importer and I'm not technical at all. If I add the Airwallex plugin to Claude, what sort of everyday jobs could I actually ask it to do?**

According to its listing in the Claude marketplace, the Airwallex plugin lets you orchestrate actions across your Airwallex account in plain language. The listing gives three examples. You can set up invoices from a PO, meaning a purchase order. You can onboard suppliers from invoices. You can also check your current cash position across currencies. The listing follows those three with "and more", so it presents them as examples and not as the full range of what the Airwallex plugin handles.